**`mail.username is set and the mail password is not`**

This message means that a self-hosted Claude Managed Agents server has a value for `mail.username` but no mail password to go with it. It appears in the server log, and the `check-mail` command shows it as well. There are two ways out: provide the password in the environment variable `CMA_MAIL__PASSWORD`, or delete `mail.username` from the settings. Whichever you choose, restart the server.